# How to add a triage pass to a Claude Agent SDK vulnerability finder (Python)

These steps follow the Claude Cookbook's vulnerability detection agent of April 22, 2026, where `MODEL_NAME` is `"claude-opus-4-7"`. Use it only on code that you are authorized to assess.

**1. Start a fresh `query()`.** Triage should not inherit the find agent's severity scores. Verifying and scoring again from scratch catches overconfident findings at low cost.

**2. Put both inputs in the prompt.** The threat model supplies the trust boundaries, and the raw findings supply the claims to test.

```python
TRIAGE_PROMPT = f"""\
Triage these findings against the source in this directory and the threat model
below. For each: verify it is real (cite the line), derive severity from
reachability across the trust boundaries in the threat model, and collapse
duplicates by root cause.

## Threat model
{threat_model}
## Raw findings
{findings_text}
"""
```

**3. Let the agent re-read the code.** Allow `Read` and `Grep`, and disallow `Bash`. `TARGET_DIR` is the directory holding the code, `ENGAGEMENT_CONTEXT` records the scope of the assessment, and `collect` is the notebook's helper that returns the agent's text.

```python
triage_options = ClaudeAgentOptions(
    model=MODEL_NAME,
    cwd=str(TARGET_DIR),
    system_prompt={"type": "preset", "preset": "claude_code", "append": ENGAGEMENT_CONTEXT},
    allowed_tools=["Read", "Grep"],
    disallowed_tools=["Bash"],
)
triaged_text = await collect(query(prompt=TRIAGE_PROMPT, options=triage_options))
```

**4. Read the result.** In the cookbook's sample run on the planted-bug file `canary.c`, `claude-opus-4-7` answered with a table of id, verdict, lines, threat, severity and notes. It marked F-01, F-02 and F-03 real and Critical. A duplicates check then found nothing to collapse, since the three bugs had distinct root causes in distinct parsers, and a coverage check compared the findings with the threats in the threat model.